**List Federation Issuers (Claude API, beta)**

List Federation Issuers is a Claude API endpoint that returns the federation issuers in your organization. Its method and path are:

```
GET /v1/organizations/federation_issuers
```

The endpoint belongs to the beta organization group of the Claude API reference. A call needs an OAuth access token that carries the `org:admin` scope, and Admin API keys are not accepted. Archived issuers stay out of the results unless the request sets `include_archived=true`.